**`server_tool_results` in the `anthropic_beta_agents` data source**

`server_tool_results` is a read-only block in the `anthropic_beta_agents` data source of the Anthropic Terraform provider, which manages Claude Managed Agents resources as code. It reports which results from the web_search and web_fetch tools contribute URLs that may be fetched. Four nested variants are defined. `all` and `none` carry no attributes, while `except` and `only` each contain a `tools` list. The block is null when not set, which allows both tools' results.

```
items.tools.agent_toolset_20260401.configs.web_fetch.url_sources.server_tool_results
  all
  except.tools
  none
  only.tools
```